Lucía runs an editorial desk with writers on both US coasts. She wants Claude to post a morning roundup in their Slack channel and drafts a message that says only "every weekday at 9am". A colleague asks whose 9am that means.

It's the right question, because schedules for Claude Tag routines, the standing jobs Claude runs in a channel, run in UTC. The way to get the intended hour is to name the timezone in each routine message, as in "every weekday at 9am Pacific" or "every Friday at 3pm Eastern".

Lucía rewrites her request before sending it:

```text
@Claude every weekday at 9am Pacific, post a summary of open threads in this channel and anything that looks like it's waiting on someone.
```

When she later adds a Friday recap, that message names its timezone too.